A graduate student named Devon has two weeks of thesis editing left and then won't need a paid assistant for the summer. He has been putting off ending his Claude Max plan because he fears losing access the moment he clicks the button, so he keeps a sticky note on his monitor reminding him to do it later.

He can cancel today. When someone cancels a Claude Pro, Max, or Ultra subscription, the cancellation takes effect at the end of the current billing period, and the paid plan keeps working until then. If Devon's period runs for three more weeks, he keeps Max through his last edits. Waiting carries more risk, since avoiding the next charge requires cancelling at least 24 hours before the next billing date. He should cancel from the platform where he originally signed up.